**Q: I've got a plugin folder sitting on my desktop that isn't in any marketplace. How do I try it out in claude.ai and in Claude Code?**

For claude.ai chat and Cowork, zip the plugin folder, then choose **Add > Upload plugin** and select the zip. The largest file that **Upload plugin** accepts is 200 MB.

For Claude Code, start it with the `--plugin-dir` flag, replacing `<path>` with the plugin's location:

```
claude --plugin-dir <path>
```

The flag loads the plugin for that one session only, so pass it again whenever you start another session that should have the plugin.